**Design note: keeping a visual style consistent across webpages made with Claude**

*Context.* When Claude builds a webpage such as a portfolio, it sometimes picks functional options: standard fonts, default colors, spacing that is adequate and no more. Different prompting techniques draw out more varied results, and a user who cares about design usually has preferences to communicate.

*Working on one page.* The route to a finished design can involve iteration. Claude produces a first version, the user judges what is missing, and the next prompt asks for those improvements. Over several rounds the user ends up with a page they like and a clear idea of the choices that got there.

*Working on many pages.* Repeating those explanations for each new piece of work is avoidable. A Skill is a package of material that lets Claude apply established standards without the user re-explaining them every time. For design work it can contain three kinds of content:

- visual references that show the intended look
- successful examples, such as a page that came out well after iteration
- specific design preferences

*Creating it.* The user can ask Claude itself to help build a content design skill, which bundles formatting preferences, aesthetic direction and quality standards into a reusable workflow. For example:

```text
Help me create a content design skill that bundles my formatting
preferences, aesthetic direction and quality standards, using my
finished portfolio page and these reference screenshots.
```

*Choosing between them.* Follow-up prompts suit the refinement of a single output, while a Skill suits standards that should hold from one task to the next.